**Two branches to write around a call that resumes itself**

Restart from the beginning of the turn when the call returns an error from a failed resuming request, since no token comes with that error. Inspect what came back when the call instead returns a turn that hit your limit or had no token: `content` may hold nothing, and an incomplete block is found in `incomplete_content`. Both branches are needed with the Claude SDK's automatic resuming for Resumable Messages, a beta feature.